**Claude lives on a server, so surely my Swift tool has to be hosted on some endpoint for it to be callable?**

No hosting is involved. Claude for Foundation Models, the beta Swift package for Apple's Foundation Models framework on the OS 27 betas, leaves the framework's `tools:` array working as it does for Apple's on-device model. Write a type that conforms to `Tool` and hand an instance to the session:

```swift
let session = LanguageModelSession(model: model, tools: [FindRestaurantsTool()])
```

With `model` as your `ClaudeLanguageModel`, the framework executes `FindRestaurantsTool` on the device whenever Claude calls it. These are known as client-side tools. Server tools such as web search are a separate kind: they run on Anthropic's infrastructure and are configured with `serverTools:` on the model.